`AbortController` handles cleanup of the event loop's requests when a TypeScript program runs the Claude Managed Agents (beta) session tool runner. Create it as `stop`, have your event loop (`followSession`) pass `stop.signal` to its requests, and call `stop.abort()` in the `finally` block around the `Promise.all`. The runner has its own method, `runner.abort()`. Here `runTools()` is your function that iterates the runner.

```typescript
const stop = new AbortController();
try {
  await Promise.all([runTools(), followSession(stop.signal).finally(() => runner.abort())]);
} finally {
  stop.abort();
}
```